Rafael, new to a hosting team, wants a quick test that the programs he installed on a Linux server start at all. They are Claude Desktop's remote server and Claude Code, preinstalled for SSH remote sessions, and his instinct is to run them right away.

Running them comes last. Signed in as an SSH user in `sh`, he first confirms with `stat` that root owns both files and their folders with the expected modes, and with `sha256sum` that the checksums equal those kept from the download. If a line differs, he runs neither file. Once everything matches, he continues in the same terminal, where `HELPER` holds the SSH helper (remote server) version and `CODE` the Claude Code version:

```bash
P=/usr/libexec/claude-desktop-ssh
"${P:?}/srv/${HELPER:?}/server" --version
"${P:?}/ccd-cli/${CODE:?}" --version
```

The first command prints the version set in `HELPER`, and the second prints the version set in `CODE`.